**Q: I'd like to tag my Anthropic Bedrock memory stores with a few labels of my own, such as which project each belongs to. Is there somewhere to put that, and how much fits?**

The `anthropic_beta_bedrock_memory_store` resource in the Anthropic Terraform provider has an optional `metadata` argument for this. It is a map of strings: key-value pairs for your own use.

Three limits apply. A store can hold at most 16 pairs, each key can be up to 64 characters long, and each value can be up to 512 characters long.

```terraform
resource "anthropic_beta_bedrock_memory_store" "example_beta_bedrock_memory_store" {
  name = "User Preferences"
  metadata = {
    project = "example"
  }
}
```